**Does the tool's logic go inside the annotated Java class?**

*Looking at the Claude Java SDK's tool runner, I assumed one class holds the parameters and the code. Am I misreading it?*

They are two pieces. For the tool runner (beta), a `BetaRunnableTool` pairs an input class with a function that runs when Claude calls the tool. The class describes the input: `@JsonClassDescription` on the class supplies the tool description, and `@JsonPropertyDescription` on each public field supplies that parameter's description. The logic goes in the function, joined to the class by `BetaRunnableTool.of`.

```java
@JsonClassDescription("Add two numbers together")
static class CalculateSum {
    @JsonPropertyDescription("First number")
    public double a;

    @JsonPropertyDescription("Second number")
    public double b;
}

BetaRunnableTool calculateSum = BetaRunnableTool.of(
    CalculateSum.class,
    input -> BetaToolResultBlockParam.Content.ofString(String.valueOf(input.a + input.b)));
```